**Claude Opus 4.6 and adaptive thinking for Java developers**

Claude Opus 4.6 and adaptive thinking became available in anthropic-sdk-java on 2026-02-05. From the same date the SDK included a warning that covered usage with thinking enabled on the new model. A project that is looking for the version where the model, the thinking feature and the warning all first appeared should look at 2.13.0 of Anthropic's Java SDK.